**How to describe a local image with Claude through LlamaIndex (Python)**

These steps follow "Multi-modal", a Claude Cookbook notebook published on March 8, 2024. It reaches Claude through `AnthropicMultiModal`, LlamaIndex's class for sending a text prompt together with images. The package names and import paths are the ones used in that March 2024 notebook.

**Step 1: install the five packages.** Run these lines in a notebook cell.

```
%pip install llama-index
%pip install llama-index-multi-modal-llms-anthropic
%pip install llama-index-embeddings-huggingface
%pip install llama-index-vector-stores-qdrant
%pip install matplotlib
```

**Step 2: put the Claude API key in the environment.** The variable is `ANTHROPIC_API_KEY`, and the notebook sets it before any `AnthropicMultiModal` object exists. Replace the placeholder with your own key.

```python
import os
os.environ["ANTHROPIC_API_KEY"] = "YOUR Claude API KEY"
```

**Step 3: turn the file into image documents.** Image documents are the loaded form of a picture that the class accepts. `SimpleDirectoryReader` takes a list of paths in `input_files`, and `load_data()` returns the documents. The sample file, `prometheus_paper_card.png`, must already be downloaded.

```python
from llama_index.core import SimpleDirectoryReader

image_documents = SimpleDirectoryReader(input_files=["prometheus_paper_card.png"]).load_data()
```

**Step 4: create the multi-modal LLM.** The notebook passes a single argument, `max_tokens=300`, and names no model.

```python
from llama_index.multi_modal_llms.anthropic import AnthropicMultiModal

anthropic_mm_llm = AnthropicMultiModal(max_tokens=300)
```

**Step 5: send the prompt and the image in one call.** The `complete` method receives the instruction as `prompt` and the pictures as `image_documents`. Printing the response shows the description.

```python
response = anthropic_mm_llm.complete(
    prompt="Describe the images as an alternative text",
    image_documents=image_documents,
)
print(response)
```